**Q: Someone told me Redacta has a HIPAA-related setting. True?**

Yes. The Redacta plugin, listed on the Claude marketplace for pseudonymising patient identifiers and personally identifiable information in text, includes a HIPAA Safe Harbor mode. HIPAA is the US Health Insurance Portability and Accountability Act. Redacta's listing states that the plugin "includes a HIPAA Safe Harbor mode and is fully reversible via a token map". The listing names the mode but does not describe how it is switched on or which identifiers it treats differently. The mode is one feature of a plugin whose general job is replacing identifiers such as names, dates of birth and emails with labelled tokens.